# Version reference: Claude Code messages that changed between releases

The wording and behavior of some Claude Code errors depend on the version. Note which component each row concerns: the Claude apps gateway server, through which an operator can cap users' spending, or Claude Code itself.

| Version range | Component | Behavior |
| :- | :- | :- |
| Before v2.1.216 | Claude Code | Every failed spend limit change showed the generic `Could not update your spend limit`. |
| Earlier than v2.1.225 | Gateway | `spend limit reached` shows no reset time or date. |
| v2.1.225 until v2.1.319 | Gateway server | The message named the period and reset time: `spend limit reached (daily; resets 2026-08-09 00:00 UTC)`. |
| Before v2.1.286, macOS | Claude Code | `Not logged in` could persist after a sign-in from another window. |
| v2.1.327 or later | Claude Code | The generic form starts `Could not remove your spend limit` when you remove the limit. |

**Missing reset information has two explanations.** An old gateway is one, and a cap of $0 is the other. When a time is shown, wait until then. A bare date such as `resets Dec 1` means 00:00 UTC on that day.

**The generic spend limit message** appears when a failure such as a dropped connection comes with no reason from the server. Retry, since the failure may be transient.

**Signing in elsewhere** normally needs no restart. An interactive session showing `Not logged in` adopts a claude.ai login made in another Claude Code window that shares its configuration directory. On macOS before v2.1.286, restart the session that still shows the message.